**Team plan Owner here. What do I turn on so members get skills from MCP servers?**

Two switches, and both are needed. One is the Skills over MCP switch, found in admin settings under Connectors. The other is the existing Skills switch. Skills over MCP is the beta feature, announced in the Claude changelog on November 24, 2026, that lets an MCP server deliver skills alongside its tools. For Team and Enterprise members who sign in with /login, it stays off until an Owner has turned on both switches.